TestChimp MCP, the Claude marketplace listing that connects Claude to a TestChimp QA project, uses OAuth for sign-in. During sign-in the user reaches a consent page and picks the TestChimp project there. The listing states the result of this arrangement in these words: "there are no API keys to copy."